**The Sign in with Google Cloud page**

The **Sign in with Google Cloud** page starts in-app Google sign-in in Claude Desktop on 3P with Google Cloud's Agent Platform (formerly Vertex AI). It appears at first launch once `inferenceVertexOAuthClientId` and `inferenceVertexOAuthClientSecret` are both set. Clicking its button opens the system browser, where the user goes through a standard Google consent flow. Meanwhile the app listens on a loopback address, which is an address on the same device, for the redirect.